The key picker shows nothing useful. A developer at a used-bookstore network created an AWS KMS key for its shelf-recommendation assistant on Claude Platform on AWS, yet the key isn't offered in the Claude Console, and he considers creating it again.

There is no need. Adding a customer-managed encryption key (CMEK) works with or without the list. On the Data retention page, under **Encryption keys**, he clicks **Add key** and enters a **Display name**. In **KMS key ARN** he would normally select the key; because it isn't listed, he clicks **Enter ARN manually** and pastes the ARN. Clicking **Add** finishes the step.

Picking from the list is optional and uses `kms:ListKeys` and `kms:DescribeKey` on the IAM principal he signed in with. The pasted value has to be the key's own ARN, since Anthropic rejects alias ARNs and multi-Region keys.